# ECS or EKS for Claude apps gateway: what each choice changes

Anthropic's AWS example runs Claude apps gateway, the private endpoint that relays Claude Code sessions to Amazon Bedrock, on either ECS Fargate or EKS. It is a working example for customer-managed infrastructure rather than a supported production deployment. The two tracks differ in their IAM roles and security groups.

**If you choose ECS, create two roles.** The task role, `claude-gateway-task`, is the identity the gateway runs with. It trusts `ecs-tasks.amazonaws.com` and holds `bedrock:InvokeModel`, `bedrock:InvokeModelWithResponseStream`, and `bedrock:CountTokens`, with no other permission. The execution role, `claude-gateway-execution`, serves the ECS agent, which pulls the image from ECR and injects Secrets Manager values. That role carries `AmazonECSTaskExecutionRolePolicy` along with `secretsmanager:GetSecretValue` and `secretsmanager:DescribeSecret` on `gateway-jwt-secret`, `gateway-oidc-client-secret`, and `gateway-postgres-url`.

**If you choose EKS, create one role.** IRSA (IAM Roles for Service Accounts) binds an IAM role to the workload. Both policy documents, the Bedrock invoke policy and the secrets-read policy, go on that IRSA role, which takes the place of the two ECS roles.

**Security groups.** The example defines groups for the load balancer (`$ALB_SG`), the gateway (`$GW_SG`), and the database (`$DB_SG`). Only the load balancer's ingress rule uses `--cidr <your-corporate-cidr>`; the gateway and database rules each reference the preceding group through `--source-group`. EKS uses neither `$ALB_SG` nor `$GW_SG`.

**The Bedrock upstream entry is the same on both tracks.** In `gateway.yaml`:

```yaml
upstreams:
  - provider: bedrock
    region: <your-region>
    auth: {}
```

An empty `auth` sends the gateway to the AWS default credential chain, which yields the task role on ECS and the IRSA role on EKS. Set `region` to the region that the IAM policy's ARNs cover.